Writing a runbook for new colleagues, endpoint engineer Kwame needs to explain which Claude Code settings count as actual policy and which delivery channels count as controlled by administrators.

Claude Code managed settings have two terms for this. A "policy key" is any settings key other than two control keys, `wslInheritsWindowsSettings` and `managedSourcesBehavior`. A file containing only `managedSourcesBehavior` therefore delivers no policy key, while one that sets `permissions.deny` does.

An "admin source" is one of the three highest-ranked managed sources: remote settings, MDM or OS-level policy (the macOS plist or the HKLM registry key), and managed settings files. The HKCU registry ranks fourth and isn't an admin source, because it is user-writable.

Kwame's runbook needs both terms, since `managedSourcesBehavior` set to `"merge"` applies every admin source that delivers a policy key.